**Do I still need the compaction edit once I already have a summary?**

*I assumed the edit only asks Claude to summarize. My new message thread starts from an existing `compaction` block, so I removed it, and now I get a 400.*

That assumption is the cause. On a Claude API message thread using threshold compaction (beta), any request that carries a `compaction` block needs the `compact_20260112` edit too, even though the summary already exists. Omitting it yields a 400 error. Restore the edit in the form threads accept, with `pause_after_compaction` set to `true` and no `instructions`:

```json
{
  "context_management": {
    "edits": [{ "type": "compact_20260112", "pause_after_compaction": true }]
  }
}
```

Send it along with the beta headers `message-threads-2026-08-12` and `compact-2026-01-12`, and keep these the same on every request of the thread.